**Claude Sonnet 5.5 on Google Cloud Vertex AI, traffic spread over several accounts. Our logs show no drops at all. Does that prove nothing was lost?**

It proves nothing unless you send the preserved-thinking beta header. Claude Sonnet 5.5 thinking blocks that are replayed by an account other than the producing one, or one linked to it, are dropped silently when the header is absent. With the header, the Claude API and Google Cloud Vertex AI report each drop like this:

```
{"type": "thinking_dropped", "reason": "organization_binding_mismatch", "path": ...}
```

Changing `prefix_mismatch_behavior` won't alter the outcome. That setting governs what happens when earlier conversation history was edited, and these drops come from routing between accounts. It has no effect on them, whichever value you choose.